**Can I pull people's ratings and comments on Smart Reports out of the Compliance API activity feed?**

The feed doesn't contain them. `GET /v1/compliance/activities` records a `claude_insights_report_feedback_submitted` activity when feedback is submitted on a Smart Report, and the event names the rated report in `report_id`, for example "insr_01HX...". The ratings themselves and the member's written comment are left out of the event. Three kinds of people can submit feedback: an organization admin, the delegate who ran the report (a member the organization allowed to run reports on a limited scope), and a member the report was shared with. The activity shows that a report was rated, without showing what was said.